"Where do I see what this thing remembers about me?" asks Walt, who manages a small landscaping crew and uses Claude to draft estimates. His app has the older Settings layout, and he has spotted the word Memory under Capabilities.

That placement tells him that he is on the legacy memory experience, still in use by a small number of people across Claude's plans. For a legacy user in the older Settings layout, the saved memory is reached by going to Settings > Capabilities and clicking "View and manage memory." Walt should know that this view doesn't include Claude Duet's working notes, which are removed by deleting Claude Duet data. If he had the updated layout, he would go to Settings > Your Claude and select "Open" or "Manage" next to Claude's memory.